**Troubleshooting: no reasoning appears for a Claude Managed Agents session**

*Symptom.* An application listens to the events of a Claude Managed Agents session and has a panel meant to show Claude's reasoning. The `agent.thinking` events arrive, but the panel stays blank.

*Cause.* This is the expected behavior. An `agent.thinking` event is a progress signal and contains none of the thinking text. An application can't read or display Claude's reasoning from it.

*A fix that won't work.* On the Claude API's Messages endpoint, the `thinking` object accepts a `display` field for adaptive and extended thinking, with values such as `"summarized"` and `"omitted"`. Developers who know that field may look for the same switch on the agent. There is nowhere to put it: Managed Agents configures thinking on its own, and `thinking` is not among an agent's fields.

*Is Claude's thinking turned off?* A blank panel doesn't show that. Managed Agents uses adaptive thinking, the mode in which Claude determines whether and how much to think, on every model apart from Claude 4.5 models. Those models get extended thinking, where Claude thinks against a token budget that Managed Agents fixes. In either mode the event holds no text.

*What to do.* Replace the reasoning panel with a status indicator, such as a label that reads "Thinking", and drive it from `agent.thinking`. If the product must show summaries of Claude's thinking, the Messages endpoint is where `display` can be set to `"summarized"`.